**When do I need to care whether my Claude product is promptable?**

The classification comes into play when you offer your own customers (end customers) Enterprise Frontier Safeguards (EFS) or, on certain models, zero data retention (ZDR). A promptable offering accepts open-ended instructions and returns open-ended output from Claude, and a non-promptable one reliably limits at least one of the two.

Three situations make the question most important:

* You want to serve end customers who aren't eligible.
* Your product uses Claude in more than one way, for example a recap and a chat.
* You plan to change what end customers can enter or see.

If any of these describes you and you're offering EFS or ZDR, work out the classification of each offering.